**axios interceptors for logging Zoom API calls**

`axios.interceptors.request.use` and `axios.interceptors.response.use` are the two hooks that the Zoom plugin's testing guide suggests for logging all requests while debugging Zoom API calls. The request interceptor prints the uppercased HTTP method and the URL, then returns the config. The response interceptor prints each response's status and URL. The Zoom plugin is a partner-built Claude plugin in Anthropic's knowledge-work-plugins repository.

```javascript
axios.interceptors.request.use(config => {
  console.log(`-> ${config.method.toUpperCase()} ${config.url}`);
  return config;
});

axios.interceptors.response.use(
  response => {
    console.log(`<- ${response.status} ${response.config.url}`);
    return response;
  },
  error => {
    console.error(`<- ${error.response?.status} ${error.config?.url}`);
    console.error('Error:', error.response?.data);
    throw error;
  }
);
```